# Reference card: SDK names before and after leaving Amazon Bedrock

Use this card when editing dependencies for a move to Claude Platform on AWS, the Claude API that Anthropic operates and AWS bills. Amazon Bedrock has two integrations: `bedrock-mantle` (the Messages API) and `bedrock-runtime` (InvokeModel and Converse).

**Packages that are renamed**

| Language | Amazon Bedrock | Claude Platform on AWS |
| --- | --- | --- |
| Python | `anthropic[bedrock]` | `anthropic[aws]` |
| TypeScript | `@anthropic-ai/bedrock-sdk` | `@anthropic-ai/aws-sdk` |
| C# | `Anthropic.Bedrock` | `Anthropic.Aws` |
| Java | `com.anthropic:anthropic-java-bedrock` | `com.anthropic:anthropic-java-aws` |
| Rust | `anthropic --features bedrock` | `anthropic --features aws` |

**Packages that keep their name.** PHP stays on `anthropic-ai/sdk`, and Ruby stays on `anthropic`.

**Go has two old paths.** A `bedrock-mantle` project drops `github.com/anthropics/anthropic-sdk-go/v2/bedrock`, and a `bedrock-runtime` project drops `github.com/anthropics/anthropic-sdk-go/bedrock`. Each adopts `github.com/anthropics/anthropic-sdk-go/v2/aws`.

**The client changes as well.** Claude Platform on AWS has a platform-specific client, currently in beta. It supersedes `AnthropicBedrockMantle` on `bedrock-mantle`, and `AnthropicBedrock` or the Bedrock/AWS SDK on `bedrock-runtime`. In Python it looks like this:

```python
from anthropic import AnthropicAWS

client = AnthropicAWS()
```

**Model IDs lose their Bedrock decoration.** Whatever the language, the strings passed to the new client must be rewritten. Claude Haiku 4.5 is `anthropic.claude-haiku-4-5` on `bedrock-mantle`. On `bedrock-runtime` it is `anthropic.claude-haiku-4-5-20251001-v1:0`, preceded by a `us.` or `global.` inference profile prefix. On Claude Platform on AWS it is simply `claude-haiku-4-5`.